**What do `mcpServers` entries look like, and does adding one change the defaults?**

*Turning on the egress policy in the Claude Enterprise MCP tunnel Helm chart.*

An entry identifies a server either by `labels`, `namespace` and `port`, or by `cidr` and `port`:

```yaml
networkPolicy:
  egress:
    enabled: true
    mcpServers:
      - {labels: {app: docs-mcp}, namespace: docs, port: 8080}
      - {cidr: 10.0.12.7/32, port: 9000}
```

Adding one does change the defaults. The policy has a default rule that allows pods in the release's namespace, and the very first `mcpServers` entry ends that rule. From then on the list has to include all of your MCP servers, including the ones that share the release's namespace. If you don't use the chart's egress policy, leave `networkPolicy` out of `values.yaml`.